**Q: Can I leave the alternatives part of the rebalance memo to Claude? I figured it would list a few plausible options so the memo looks thorough.**

The template forbids that. In the Rebalance Rationale Memo of Anthropic's Claude for Financial Advisors plugin, Alternatives Considered holds only approaches the advisor actually weighed and set aside, along with the reason. The template's examples are a rebalance funded from new contributions, a partial rebalance to the band edge, and deferring to the next tax year, each applying only where the advisor considered it. Its instruction to Claude is explicit: "Never an alternative this draft invented on their behalf." If you haven't weighed anything yet, the entry is "— advisor to complete".